**Q: I tick off a step as done in my UI every time `workflow_run.phase_ended` arrives from a Managed Agents session. Is that safe?**

Not as a sign that the work is done. In Claude Managed Agents (beta), `workflow_run.phase_ended` is emitted when a workflow run's plan leaves a phase, or when the end of the run closes the phase. It does not say whether the plan finished the phase's work or why it left. What you can rely on is the pairing and the order: there is one ended event for every `workflow_run.phase_started` event, its `phase_started_id` identifies the started event that opened the phase, and it arrives before the run's `workflow_run.status_ended`. Marking the step as "closed" matches what the event reports.